**`permissionDecision: "deny"` in a `PreToolUse` hook (Python Agent SDK)**

Setting `permissionDecision` to `"deny"` blocks a tool call from a `PreToolUse` hook in the Python Agent SDK. The key sits inside `hookSpecificOutput`, next to `hookEventName` (set to `"PreToolUse"`) and a `permissionDecisionReason` string that explains the block. The hook below denies any Bash command containing `rm -rf /` and returns `{}` for everything else.

```python
async def validate_bash_command(input_data, tool_use_id, context):
    if input_data["tool_name"] == "Bash":
        command = input_data["tool_input"].get("command", "")
        if "rm -rf /" in command:
            return {
                "hookSpecificOutput": {
                    "hookEventName": "PreToolUse",
                    "permissionDecision": "deny",
                    "permissionDecisionReason": "Dangerous command blocked",
                }
            }
    return {}
```